The `baseline/` directory holds the output of a fresh eval run for a Claude app, and its default location is `.claude/hillclimb/<flow>/baseline/`. A hillclimb loop run later adds version directories beside it:

```
.claude/hillclimb/<flow>/
  baseline/
  v1/
  v2/
```

This layout is the default for a new start, not a requirement. A team may keep a results layout it already likes, provided every case stores its full transcript, `usage`, cost and grade from the same model call.